**When will I find out that a file ID or repo attached to a Managed Agents session is bad?**

I'm designing error handling. My assumption is that a mistyped file ID only blows up once the agent tries to open the file, so I was going to watch for that during the run.

**Answer:** Put that handling around session creation. In Claude Managed Agents (beta), resources are the files, GitHub repositories and memory stores attached to a session, and they are resolved while the session is being created. A bad `file_id` or an unreachable repository therefore surfaces on the create call rather than mid-run.

In the TypeScript SDK, the call to guard is `client.beta.sessions.create`. When it fails because of a resource, correct the `file_id` or sort out access to the repository, then create the session again.